**Archiving a Claude project keeps its sharing intact**

Archiving a Claude project does not reset its sharing permissions and does not remove members. All members, their permission levels, and the project knowledge (the content uploaded for use across the project's chats) are preserved. Unarchiving restores everything exactly as it was. Revoking someone's access is a separate step, done by removing that person in the project's sharing settings. Project sharing is a Team and Enterprise plan feature.